# Worked example: preparing three applications for Anthropic SDK tracing

A team runs three applications and wants OpenTelemetry spans from the Anthropic SDK in each:

| Application | Language | Model | Uses the OpenTelemetry SDK? |
|---|---|---|---|
| Batch summarizer | Python | `claude-haiku-5-5` | Yes |
| Chat backend | TypeScript | `claude-sonnet-5-6` | No |
| Storefront helper | PHP | `claude-opus-4-8` | No |

**Checking the models.** OpenTelemetry tracing supports the Haiku models `claude-haiku-5-5` and `claude-haiku-4-5-20251001`. The supported Sonnet models are `claude-sonnet-5-6`, `claude-sonnet-5-5`, `claude-sonnet-5` and `claude-sonnet-4-6`. For Opus, support covers `claude-opus-5-6`, `claude-opus-5-5`, `claude-opus-5`, `claude-opus-4-8`, `claude-opus-4-7`, `claude-opus-4-6` and `claude-opus-4-5-20251101`. All three of the team's models qualify. The remaining supported models are `claude-fable-5-2`, `claude-fable-5-1`, `claude-fable-5`, `claude-mythos-5-2`, `claude-mythos-5-1`, `claude-mythos-5` and `claude-mythos-preview`.

**Python summarizer.** OpenTelemetry is already in place, so the team only upgrades the Anthropic package and leaves out `pip install opentelemetry-sdk`, which a Python application without the OpenTelemetry SDK would need.

```bash
pip install --upgrade anthropic
```

**TypeScript backend.** This one starts without OpenTelemetry, so four OpenTelemetry packages follow the latest Anthropic SDK.

```bash
npm install @anthropic-ai/sdk@latest
npm install @opentelemetry/api @opentelemetry/sdk-trace @opentelemetry/context-async-hooks @opentelemetry/core
```

**PHP helper.** Composer installs the Anthropic SDK alongside Guzzle at `^7`. Since the helper has no OpenTelemetry SDK, a second command adds it.

```bash
composer require "anthropic-ai/sdk" "guzzlehttp/guzzle:^7"
composer require open-telemetry/sdk
```

The result is one command for Python and two each for TypeScript and PHP.